**Action names and `null` in Claude Code keybindings**

In Claude Code's `~/.claude/keybindings.json`, each entry of a block's `bindings` map has a keystroke as its key. An action name as the value binds the keystroke to that action, while `null` as the value unbinds it. The example below binds `Ctrl+E` to `chat:externalEditor`, which opens an external editor, and unbinds `Ctrl+S`. Both changes apply in the `Chat` context, the main chat input area.

```json
{
  "bindings": [
    {
      "context": "Chat",
      "bindings": {
        "ctrl+e": "chat:externalEditor",
        "ctrl+s": null
      }
    }
  ]
}
```